When a hook that posts to a web endpoint fails, the action that triggered it can either proceed or be stopped, and Claude Code lets the hook's author choose. The value `"continue"` lets the action go ahead, while `"block"` prevents it. Both are values of `onFailure`, which can be set on an HTTP hook (`"type": "http"`) or left out. Setting it depends on running Claude Code v2.1.295 or a later version.